**I assumed Anthropic made the ShipBob connector and that it's something only certain merchants get. Is that right?**

No, on both points. The ShipBob connector for Claude is built and maintained by ShipBob itself, even though you find it in the Claude marketplace. Availability is not limited to a subset of customers either: ShipBob's listing describes the connector as "Included for every ShipBob merchant." Any merchant with a ShipBob account is therefore covered. The connector gives Claude live access to that merchant's orders, inventory, products and shipments across every channel and fulfillment center on the account, and ShipBob is the company responsible for its upkeep.